Combining Zoom Server-to-Server (S2S) OAuth with webhooks involves three jobs: calling the API from a server with S2S tokens, minting those access tokens correctly through `account_credentials`, and taking in events while handling URL validation and signature verification. The Zoom plugin, a partner-built Claude plugin in Anthropic's knowledge-work-plugins repository, assigns one skill to each job in its use-case guide on this pattern. In the listed order, the API calls go to zoom-rest-api (1), token minting goes to zoom-oauth (2), and event handling goes to zoom-webhooks (3).